**Q: Is iTerm2 a supported value for `teammateMode` in Claude Code? I also got a warning about something called `it2`.**

Yes, `"iterm2"` is a valid value. Claude Code 2.1.186 (June 22, 2026) added the `teammateMode: "iterm2"` setting, written like this in JSON:

```json
{
  "teammateMode": "iterm2"
}
```

The warning came with the same change. Version 2.1.186 added a warning that appears when auto mode cannot find the `it2` CLI, a command-line tool, so seeing it means Claude Code looked for `it2` and didn't locate it. Both the setting value and the warning date from 2.1.186, and `claude --version` shows whether your install includes them.